Anthropic's research on software development impact, as cited in the Claude Code ROI guide in the anthropics/claude-code-monitoring-guide repository, broke queries down by programming language. It found that JavaScript/TypeScript dominated usage at 31% of queries. HTML/CSS followed at 28%, and Python came next at 14%. The guide presents these shares in its discussion of how to understand developer productivity impact.